**Q: `/schedule` told me it's "available with Claude for Enterprise." Does that mean only Enterprise customers get scheduled tasks?**

No. Claude Code cloud scheduled tasks, currently in research preview, are available on Pro, Max, Ultra, Team, and Enterprise plans. The message points to your credential. When you are authenticated with a Console API key or an Anthropic profile, and feature-flag fetching is enabled, submitting `/schedule` shows:

```
/schedule is available with Claude for Enterprise — ask your admin about migrating from API-key access
```

The command needs a claude.ai subscription login. Remove `ANTHROPIC_API_KEY` or `ANTHROPIC_AUTH_TOKEN` from your shell and `apiKeyHelper` from `settings.json`, and switch off any profile you use. Before v2.1.268, a fully signed-out session also showed this message.